**What the Claude Cookbook latency recipe includes and leaves to you**

"Multi-agent teams under latency pressure and budgets" is Python starter code in the Claude Cookbook, and it has no task built in. The developer brings the tools, the prompts and the question for the lead agent and its helpers. What the notebook does run is a short smoke test at the end, which shows the shared clock line, such as `[elapsed 252s]`, reaching every agent. A run's own log is enough to check that each agent saw it.